**I built Anthropic's `ant` CLI from source with Go, but my shell can't find the command. What did I miss?**

The likely cause is your `PATH`. A source install of `ant`, the command-line tool for the Claude API, requires Go 1.26.11 or later and uses this command:

```bash
go install github.com/anthropics/anthropic-cli/v2/cmd/ant@latest
```

`go install` places the binary in `$(go env GOPATH)/bin`, and your shell finds `ant` only when that directory is on `PATH`. Add it if it's missing:

```bash
export PATH="$PATH:$(go env GOPATH)/bin"
```

Then run `ant --version` to check. Should the binary be absent from that directory, confirm that your Go version meets the 1.26.11 minimum.